Two questions keep coming up for Amara, a data engineer at a logistics firm. How far can she rely on work that Claude Code did while nobody was watching? And where can she learn about passing things along to her colleagues?

The place to start is "Verify and share", the last of the four teaching sections in the Claude Academy course "Claude Code in action". The section has two lessons, "Trust it: Verifying unsupervised runs" and "Plugins", in that order.

For her first question, Amara opens "Trust it: Verifying unsupervised runs", whose title names exactly the situation she is worried about. She then moves on to "Plugins", the other lesson under the "Verify and share" heading and the final lesson of the course before the quiz.